Plan first, then validate, then execute, then verify, and roll back only when that is needed: this is the five-phase sequence for running a multi-environment deployment in one of Anthropic's example agent files. The phases are numbered 1 through 5 as Planning, Validation, Execution, Verification and Rollback. They make up the orchestration process of `agents/orchestration/deployment-orchestrator.md` in the sample `enterprise-devops` Claude Code plugin.